**Q: I assumed an age discrimination plaintiff only has to show that age was one motivating factor. Is that what the ADEA template in claude-for-legal says?**

No, the template sets a stricter standard. In Anthropic's claude-for-legal repository, the claim-chart skill's element templates base ADEA disparate treatment on *Gross v. FBL Fin. Servs., Inc.*, 557 U.S. 167 (2009), and the fourth element requires but-for causation: "age was the but-for cause of the adverse action (not merely a motivating factor)." The first three elements are that the plaintiff is 40 or older, was qualified for the position, and suffered an adverse employment action. These four make up a baseline list, which the file says should be confirmed against the jurisdiction's pattern jury instruction or the governing statute before evidence is mapped.